**`idle` does not prove that work is finished**

In Claude Managed Agents (beta), `idle` says that the session's agent is waiting for input, and it says nothing definite about completion. A session can hold this status while one of its workflow runs is still open, meaning that the run has not yet ended. Code that treats `idle` alone as a signal that the work is done can therefore act too early.